An in-house lawyer's configuration lists three places where matter documents live, including a SharePoint legal folder. Today that folder can't be reached. She worries that a timeline built anyway will look complete when a third of the material was never opened.

Anthropic's litigation-legal plugin addresses this in its `/chronology` skill, which extracts dated events from the document sources declared in the plugin's configuration and from files the user uploads. When a declared document source can't be accessed, the skill tells Claude to name it explicitly in the Gaps section of the output rather than silently proceeding. In her case, the SharePoint folder would be listed under Gaps, so anyone reading the chronology can see which location went unread.